**Q: When exactly do I have to pin a marketplace for automatic plugin installs in Claude Desktop on 3P?**

A pin is needed when an `allowedPluginMarketplaces` entry is on a public host and its `installationPreference` is `auto_install` or `required`. For a `github` or `git` source, the pin is a full commit SHA in `ref`; a branch or tag doesn't count. For a `url` source, it is `manifestSha256`, the SHA-256 of the `marketplace.json` file.

```json
{
  "source": "github",
  "repo": "acme/plugins",
  "ref": "<full commit SHA>",
  "installationPreference": "required"
}
```

Two cases need no pin. One is a private repository fetched with a credential. The other is the group of four marketplaces that Anthropic curates, when they are used with no `ref`.